The Marketing Material Self-Review Tool is one of the Claude-powered workflows built by Anthropic's legal team. It lets the company's go-to-market employees check their own content before sending it to Legal for final review. A marketer pastes a draft into a Claude Project, and Claude analyzes the text using a skill that captures the legal team's historical guidance and its review framework.